The Playwright plugin, Microsoft's browser automation MCP server in the Claude marketplace, is used by asking Claude for browser tasks in natural language. Its listing says that Claude will then use the appropriate browser automation tools to complete them. Example prompts from the listing include "Navigate to example.com and take a screenshot", "Click the Submit button and wait for the confirmation message" and "Run an end-to-end test that verifies the checkout flow works correctly".